**Q: Our company buys everything through Google Cloud. Can we use Anthropic's own Claude API and still get billed by Google?**

Yes. The offering is called Claude Models on Google Cloud (Anthropic managed). It is the Claude API operated by Anthropic, and you reach it through a Google Cloud project. Three things come from the Google side: you authenticate with Google credentials, access is controlled by Google Cloud IAM (Identity and Access Management), and charges are billed through Google Cloud Marketplace. The parenthetical in the name tells you who runs the service, which here is Anthropic. So your Google Cloud project handles identity, permissions and billing, while the API answering your requests is the Anthropic-operated one.